**I'm an account executive. Am I right that the Actively plugin for Claude is meant for people in my role, and that it covers things like prepping for meetings?**

Yes on both counts. The Actively listing in the Claude marketplace says that the plugin is designed for SDRs, AEs, AMs and revenue leaders: sales development representatives, account executives, account managers and the people who lead revenue teams. It targets those who need deep, contextual account knowledge directly inside Claude. Meeting prep is one of the named uses. The listing describes a range that runs "from meeting prep and deal strategy to territory prioritization".